The owner of a dental supply distributor has two questions before adding Allo to Claude: can summary formats be set up and removed, and is there any way to manage an agent and the knowledge it draws on?

The Allo plugin's listing on the Claude marketplace names three summary template tools:

```
allo_create_summary_template
allo_get_summary_template
allo_delete_summary_template
```

For agents, it names three more:

```
allo_get_agent
allo_add_agent_knowledge_website
allo_delete_agent_knowledge
```

The template tools come in create, get and delete forms. Among the agent tools, the one that adds knowledge has `website` in its name, and a separate tool deletes agent knowledge. Allo is described in its listing as an AI-powered sales communication connector, and it is available at claude.com/marketplace/plugins/allo.